**Q: I turned on context editing and figured small, frequent clears would keep things leanest. Good plan?**

Frequent small clears work against prompt caching. On the Claude API, context editing clears older content from a long conversation on the server, and each clear restarts the prompt cache at that point. A restart gives up cache reads, which are what let a call skip reprocessing the prefix and return its first token sooner.

Clear enough content at once to make each restart worth it. Then check recall on your eval, meaning whether the model still handles questions that depend on earlier turns. If you combine context editing with a message thread, check how the two work together before enabling it.